# Role Routing in the litigation-legal Cold-Start Interview

The litigation-legal plugin, in Anthropic's GitHub repository anthropics/claude-for-legal, is set up through a skill named `/cold-start-interview`. The skill interviews the user and writes a practice profile, a `CLAUDE.md` file that the plugin's other skills read. Early on it asks a branching question: "How do you work litigation?"

Four answers are offered. In-house counsel manage a portfolio: they own many matters at once, outside firms run most of them, and status rollups and board memos are part of the job. A firm associate or paralegal produces the work product itself, going deep on one or a few matters through brief drafting, discovery, deposition prep and document review. A solo or small-firm lawyer runs a caseload, handling intake, triage, advice and drafting with no partner above, on contingency or retainer economics. The fourth answer is "Something else."

The choice is recorded in a `## Role` section at the top of the profile, using one of these values:

```
in-house | firm-associate | solo | other
```

Downstream skills read that value to pick defaults, such as chronology mode, which commands are primary and which vocabulary to use. /matter-intake, /portfolio-status and /oc-status are among the skills it affects.

The role also decides which parts of the interview run. The value `in-house` runs the In-house path (Pillars 1–3), which covers reserves and board memos, and it skips the firm-associate and solo sections. The value `firm-associate` runs the Firm-associate path (Parts A–D), which covers case theory and seed briefs, and it skips the in-house portfolio, outside-counsel and board-memo questions along with the solo caseload and economics questions. A user who answers `other` gives a one-sentence description, and the skill tells Claude to pick the closest branch.